A help-desk technician is writing an internal guide for colleagues who use NotePlan on their Macs alongside Claude. She needs the exact name of every tool that the connecting plugin offers, spelled correctly, so that her guide matches what the marketplace shows.

The plugin is Noteplan, an MCP server in the Claude marketplace for interacting with the NotePlan app on macOS. An MCP server of this kind exposes named tools, and Noteplan provides twelve:

```
noteplan_get_notes
noteplan_manage_note
noteplan_edit_content
noteplan_paragraphs
noteplan_search
noteplan_folders
noteplan_filters
noteplan_eventkit
noteplan_memory
noteplan_ui
noteplan_plugins
noteplan_themes
```

Every name begins with the prefix `noteplan_` and is written in lowercase with underscores between words. One detail deserves care when copying: `noteplan_get_notes` ends in the plural, whereas `noteplan_manage_note` ends in the singular. She can check her guide by counting twelve entries, from `noteplan_get_notes` to `noteplan_themes`.